Source code folders and system folders are off limits when choosing what Claude may search and read on a Mac. A user can add their home folder, but its hidden files and Library are left out. These restrictions apply to the folders added under Settings > This Mac in Claude Duet for Mac. For Team and Enterprise members, folders fall under the same organization setting that controls computer use.